# FAQ: when Claude Code declines an action on a background session

Background sessions are Claude Code conversations that run without an attached terminal, managed in the research-preview agent view (`claude agents`). Some refusals are deliberate results of particular releases.

**Why didn't `/background` move my session?**
A `/ship` or `/steward` watch may be on. Version 2.1.331 made `/background` hold the session in place in that case, where earlier the move went ahead and ended the watch. That release also prevented these watches from starting in a background session.

**Why was my `--bg` argument refused?**
Since v2.1.299, `--bg` and `--background` have counted as the flag only before a bare `--` and outside another flag's value, and an ambiguous position has been rejected. Earlier, sending that text as a prompt or reply to a background session could launch new sessions again and again without delivering it.

**Why wasn't my peek reply waiting after the restart?**
A peek reply is sent while checking on a session from agent view. Version 2.1.290 stopped saving an undeliverable one for the next restart in two cases: it starts with `/`, or it answers a predefined-choice question while the session's process is running.

**Does a submodule prevent me from deleting a session's worktree?**
When git or a `WorktreeRemove` hook cannot remove the worktree, the delete is refused, and Claude Code can offer to remove the directory anyway on a second delete. Before v2.1.274, any submodule checkout blocked that offer, citing a nested repository. From v2.1.274, a checked-out submodule verified to have no uncommitted changes to tracked files stopped blocking it. Uncommitted work inside a submodule counts as uncommitted changes, and the message names that submodule.